On the bus home, a sixth-grade math teacher wants tiered worksheets for tomorrow but has no file on his phone. He types only "IM Grade 6, Unit 2, Lesson 3," meaning Illustrative Mathematics. Under the k12-lesson-differentiation skill from Anthropic's anthropics/k12-teacher-skills repository, that is enough.

The skill calls this Scenario B3. It applies to math or science only, when a teacher names a curriculum lesson by position or by title. "The OpenSciEd lesson on ecosystem dynamics" would also qualify. In this case Step 1, identifying the source lesson, counts as complete. Claude is told to proceed directly to Step 2, the standards-grounding step, where the `find_curriculum_lessons` tool will retrieve the lesson materials. The skill explicitly instructs Claude not to ask the teacher to upload or link the lesson.